**Bundling a package's code into a directory plugin**

Bundling means shipping a package's code inside the plugin instead of launching or installing it. In the Claude plugin directory, this removes the launcher or install finding. It doesn't guarantee that the plugin avoids a reviewer hold, though. Validation in the developer portal and the scan after submission check the bundled file like any other file in the plugin folder, and that includes the 256 KiB limit on files that aren't images or fonts.